**Client wants the model transcripts from our engagement. Allowed? We're a Cyber Defender Program managed service.**

That isn't allowed. Managed Services under the Anthropic Cyber Defender Program Requirements (version 1.0, effective November 16, 2026) are deliverables-only. An Approved End Customer, meaning the client you are approved to serve, receives finished artifacts such as reports, findings and PRs.

Three things stay out of the client's hands: direct model access, transcripts and raw model output. You can send the client your finished report on the vulnerabilities found, or a PR with a fix, but you can't send the session transcript behind it, forward the model's unprocessed output, or let the client prompt the model directly. This control must be in place at all times for a Managed Service.